Equal model counts can hide a mismatch. Two platforms offer four models apiece for keeping thinking valid after an API-written summary (the compaction and preserved thinking beta on the Messages API), and an app using Claude Haiku 5.5, Claude Sonnet 5.5, or Claude Opus 5.5 finds support on both. An app using Claude Sonnet 5.6 finds it on only one of the two, Microsoft Foundry (hosted on Azure), whereas Claude Fable 5.1 is listed only on the other, Amazon Bedrock.